Builds on Ana's small CI machine have become slow and memory-hungry, and her recipe app only ever sends simple messages to Claude. One saving is available in Anthropic's Rust SDK, the `anthropic` crate (public beta). Its `managed-agents` Cargo feature is on by default and enables the Managed Agents methods of `client.beta()`: `agents`, `sessions`, `environments`, `deployments`, `deployment_runs`, `vaults`, `memory_stores`, `dreams` and `tunnels`.

Ana calls none of them, and disabling the feature reduces both the time and the memory that the build needs. She turns off the default features and names the two that she keeps, `rustls` for TLS and `log` for log forwarding:

```sh
cargo add anthropic --no-default-features --features rustls,log
```

If her app later needs Managed Agents, she must enable `managed-agents` again to get those methods back.